`"type": "except"` under `client_tool_results` lets you name a client tool whose results should not supply URLs to the Claude API's web fetch tool. A typical target is a `run_code` tool, since it returns whatever Claude's code prints. The named tool must also be in the request's `tools` array. Other client-side tools can still return Claude's text, for example in an error message that quotes it.

```json
{
  "type": "web_fetch_20260318",
  "name": "web_fetch",
  "url_sources": {
    "client_tool_results": {
      "type": "except",
      "tools": [{ "type": "tool_reference", "name": "run_code" }]
    }
  }
}
```